Players of a tabletop war game ask a rules helper questions mid-match. The developer wants first answers quick and any second try on a backup model at the ordinary pace. Her draft entry says `speed: "standard"`, copied from a server-side setup.

Her app uses client-side fallback, where refusal fallback middleware in the Claude SDK resends a refused request to another model, and its requests use fast mode (`speed: "fast"`). Here the right value on each entry is `null`, not `"standard"`. A `null` removes `speed` from the retry, which then runs at standard speed. In the TypeScript SDK the entry is:

```typescript
{ model, speed: null }
```

Omitting the field doesn't do the same job: such an entry retries at `"fast"`, which returns a 400 error on a model with no fast mode.